An administrator at a camping gear rental company spotted a signing authority that no engineer could explain, removed it, and closed the ticket. The developer who maintains the reservations tools asks whether that settles the matter.

It doesn't. If nobody can account for a certificate authority (CA) under **Certificates** on a Claude Enterprise MCP tunnel's page, the team also follows the procedure for responding to a compromised tunnel. That applies even when the Owner has already revoked the CA.

There is one case to rule out first. A single entry for a CA that an install lost counts as accounted for, unless its key could be exposed. If the rental company's entry matches a CA that an install lost, and the key couldn't be exposed, it is explained; otherwise the compromise response goes ahead. For a research preview tunnel, this applies on release 3.0.0 or later.